After Elliot moved his inventory connector's MCP server to `mcp.example.com`, his test calls for Claude file transfers (an experimental MCP extension) started returning `421`. A teammate trying a browser-based client got a `403` with a different message.

Two separate settings are involved, and each has a Python name and a TypeScript name.

When the server responds with `421`, or with `403` and `Invalid Host`, list your host name in `allowed_hosts` (Python) or `hostHeaderValidation` (TypeScript). For Elliot, that host name is `mcp.example.com`.

When the server refuses a browser-based client with `403` and `Invalid Origin`, the missing entry is the client's. In Python, list the client's origin in `allowed_origins`. In TypeScript, list the client's host name in `originValidation`.